# The simulation chain from start to finish in Clinical Trial Forecast

Anthropic's Clinical Trial Forecast skill (repository `anthropics/life-sciences`) forecasts a trial with a Monte Carlo simulation. Its `sim_finalize.md` prompt has Claude record the architecture in `flow.json` and lists the chain to be covered, in this sequence.

**First, the epistemic draws.** These are the phase 2 estimate and its sampling error, winner's-curse/shrinkage, phase 2→3 retention/attenuation, the control-arm rate, co-primary translation and correlation, the between-trial shock and population/regimen penalties.

**Next, the trial realisation.** Arm sizes, responders, dropout/imputation and the co-primary joint draw belong here.

**Then, the analysis.** It covers the test, alpha, multiplicity and the success rule.

**Last,** program-level combination, operational failure modes and the outputs complete the chain.

The file typically divides this chain into 8-14 ordered stages. A stage carries an `id`, a `label` of up to 4 words, a `sublabel` of up to 10 words and a `category` of "input", "transform", "trial", "analysis" or "output". Its `description` explains in 2-4 plain sentences what is drawn or computed and why, `math_detail` gives the exact equations or sampling rule in LaTeX-style text, `params_used` lists parameter ids, and `code_ref` names the functions in `simulate.py`.

Model order also governs `effect_waterfall.png`, the figure that opens the report. It starts at the reported phase 2 effect, adds one bar for each adjustment that the parameter sheet actually applies, reaches the median true phase 3 effect and ends at the observed effect conditional on success. One parameter may not be split over several bars, and a mechanism priced inside another gets no bar. The steps use the model's medians so that they sum to the true-effect median. Two reference lines mark the design's detectable difference and the 80%-joint-win threshold.